`skipDangerousModePermissionPrompt` controls the confirmation dialog that Claude Code shows before `bypassPermissions` mode, and it counts only from certain places: user settings, local settings, managed settings, and files passed with `--settings`. Background sessions are narrower and count just user and managed settings. An untrusted repository can't skip the dialog for you. The key is unset by default, so the dialog appears. Setting `false` equals leaving it unset, which means a `true` in another of these files still skips the dialog.